# Who owns this ticket? Assigning non-retryable Claude API errors

An internal help desk receives reports of failed Claude API calls. Many reporters have already retried several times. For most 4xx responses that cannot succeed: 400, 401, 402, 403, 404 and 413 are all non-retryable. Only 429 `rate_limit_error` may be retried, and not when a monthly spend cap caused it. The team names below are examples.

**402 `billing_error`: finance or the account owner.** The cause is a billing or payment problem.

**403 `permission_error`: the platform administrator.** The credential is not allowed to do what was asked.

**413 `request_too_large`: the application developer.** The request exceeds the size limits and has to be made smaller.

**401 `authentication_error`: whoever manages the service's credentials.** The usual cause is an invalid or missing API key.

**404 `not_found_error`: developer first, then administrator.** The endpoint may be unknown or the model may not be found, which the developer can check in code. The model may also be unavailable to the organization, which is an access question.

**400 `invalid_request_error`: usually the developer, with one exception.** A format or parameter mistake is a code fix. One message needs two owners:

``Unexpected value(s) `<value>` for the `anthropic-beta` header.``

The API sends this text when the beta value does not exist, and it sends exactly the same text when the organization is not enabled for a real value. The wording cannot settle which case applies. The developer confirms that the value is typed correctly, and the administrator confirms that the organization has it enabled. A beta that is not enabled arrives as a 400, so help desk staff should not expect a 403 for it.